# Which MCP tunnel endpoint to call: `/v1/tunnels` or the Admin API's Get Tunnel?

Anthropic's API has an older and a newer path for MCP tunnels, and the choice depends on whether the integration already exists.

**The older path** includes Get Tunnel on the Admin API, `GET /v1/organizations/tunnels/{tunnel_id}`, which fetches a single tunnel in the caller's organization by its ID. It is marked deprecated and is due for removal after a migration window.

**The newer path** is `/v1/tunnels` on the Claude API, which supersedes the Admin API endpoint.

## If the integration is new

Build on `/v1/tunnels`. Requests should send the header `anthropic-beta: mcp-tunnels-2026-06-22` and authenticate with a WIF token, and that token has to carry the `workspace:manage_tunnels` scope. Starting new work on the organization-level endpoint would tie it to a path that is going away.

## If the integration already calls Get Tunnel

It keeps working for now. During the migration window, calls to `/v1/organizations/tunnels/{tunnel_id}` still succeed with the `mcp-tunnels-2026-05-19` beta header and the `org:manage_tunnels` scope. That allowance lasts only as long as the window does, so such an integration needs to move to `/v1/tunnels` before the Admin API endpoint is removed.

| Situation | Path | `anthropic-beta` value | Scope |
|---|---|---|---|
| New integration | `/v1/tunnels` | `mcp-tunnels-2026-06-22` | `workspace:manage_tunnels` on a WIF token |
| Existing integration, during the migration window | `/v1/organizations/tunnels/{tunnel_id}` | `mcp-tunnels-2026-05-19` | `org:manage_tunnels` |